# Decision guide: which element a Claude Code mod should draw

A Claude Code mod composes its interface from elements. The choice follows from what has to appear on screen. The examples are JavaScript calls returned from a `ui.render` hook.

**Prose that is already formatted.** Choose `Markdown`, which formats like Claude's replies, and pass the string in `text` rather than `children`.

**A web address.** Choose `Link`, as in `Link({ href: 'https://code.claude.com/docs', label: 'Claude Code docs' })`. The label comes first and the URL follows it as text. Do not count on a click opening it, since that varies with the user's terminal.

**Source code.** Choose `Code`, and identify the language in one of two ways: name it in `language`, or pass a `path` and let Claude Code infer the language from it. Add `startLine` to number the lines, beginning at that number.

```javascript
Code({
  language: 'javascript',
  startLine: 1,
  source: "const name = 'mods'\nconsole.log('hello ' + name)",
})
```

**A change to a file.** Choose `Code` again, this time with `format: 'diff'`. The `source` then holds unified diff hunks, either one or several.

```javascript
Code({
  format: 'diff',
  source: '@@ -1,2 +1,2 @@\n # Setup\n-Run it once.\n+Run it twice.',
})
```

For both uses of `Code`, the VS Code extension shows only the plain `source`, without colors, line numbers or diff shading.

**Something the user answers.** Choose `Button`, `Input` or `Select`. These three are the controls. Tab moves between them, and the user operates the one that holds the focus.